**Q: There's a `system.message` event partway through my Managed Agents session history. What is it, and could it contain an image?**

It is a mid-conversation system message. In the beta Managed Agents API, the `system.message` event carries system-role content that is appended to the session as a `role: "system"` turn. It can't hold an image, because `content` is a text-only array: each block has `type: "text"` and a `text` string. A block looks like this:

```json
{"type": "text", "text": "Keep replies brief from here on."}
```

The event also has an `id` and an optional `processed_at` timestamp, which may be null. To list only these events, pass `system.message` in the `types[]` parameter of `GET /v1/sessions/{session_id}/events`.